**Who is responsible for what when a session has memory**

A memory store attached to a Claude Managed Agents session is stored by Anthropic and copied into the sandbox. In a self-hosted setup with one container per session, the duties divide as follows.

| Party | Duty |
|---|---|
| `ant beta:worker poll --on-work <script>` | Stays on the host and runs the script once per work item |
| Your script | Starts a fresh container for the session |
| Container entrypoint | `ant beta:worker run --workdir <dir>` for sessions without memory needs; the SDK worker when memory stores are needed |
| `EnvironmentWorker` | Registers the store directories in `allowed_roots` and `read_only_roots`, the path lists for the file tools (`bash` is not subject to them) |
| You | Provide the operating system and binaries described below |

The entrypoint row deserves attention because a wrong choice does not stop the session. The CLI worker does not mount memory stores, yet it still runs a session that attaches one. The agent looks in `/mnt/memory/<store-name>/`, finds nothing, and no change syncs back. Calling `EnvironmentWorker.handle_item()` in the sandbox, with the CLI poller left on the host, resolves this. That method services one already-claimed work item without polling.

Your share is the platform. Memory stores require a POSIX host, meaning Linux or macOS, with a writable `/mnt/memory`; the worker's use of `O_NOFOLLOW` when opening memory files rules out Windows. The SDK helpers in every language expect `/bin/bash` at that literal path and do not look it up through `PATH`. A TypeScript entrypoint adds Node.js 22+, `unzip` and `tar` on `PATH`, whereas Python and Go rely on their standard libraries for archive extraction.